Filling in a form in a web app or navigating the menus of a desktop program calls for seeing an interface and acting on it. Claude handles this by capturing screenshots and sending mouse and keyboard commands. The developer can run the environment personally (self-hosted) or rely on one that Anthropic hosts. Among the Anthropic-provided tools on the Claude API, this capability for visual interfaces is called computer use.